`effort`, when left unset in a Claude API request, falls back to the default of the model being called. That default differs by model. As a result, a request with no `effort` value can run a level higher or a level lower after the application changes models. A cost profile should look up the default for the model in use.